**Six named workflows for Automox users in Claude**

Patch Tuesday, security posture, failure triage, device investigation, group onboarding and policy audit are the subjects that six workflow prompts are named after. In that order, the identifiers are `patch_tuesday`, `security_posture`, `triage_failure`, `investigate_device`, `onboard_group` and `audit_policy`. Together they form the full set of workflow prompts in the official Automox MCP server, a Model Context Protocol server packaged as a Claude Desktop Extension.